`"ask"` is the `permissionDecision` value a Claude Code `PreToolUse` hook returns to have the user confirm a tool call. In auto mode it normally sends the call to the permission prompt, and the auto mode classifier doesn't decide it. Calls that Claude Code's own checks flag too follow another path; these include writes to protected paths and commands that ask to run outside the sandbox. The classifier can deny such a call before any prompt appears. When it approves, the call normally still reaches the prompt.